**Which gateway credential stays with administrators**

Full administrative control of a LiteLLM proxy goes to anyone who possesses one particular secret. When that third-party proxy is the LLM gateway for Claude's Office add-ins, the secret should be long, random, and prefixed with `sk-`. It belongs in a secret manager, and nobody outside the administrator group should receive it. In the example configurations it arrives through the `LITELLM_MASTER_KEY` environment variable. This credential is the LiteLLM master key.